**Where the action name went after migrating computer use**

A dispatcher that reads `input.action` to decide between a click and a keypress finds no such field once a Claude API integration moves off the earlier computer use versions. The action now arrives as the `name` of the `tool_use` block, beside `"toolset_name": "computer"`, and your code should route on those two fields together. Remaining inputs such as `coordinate` stay as they were. These fields of a JSON block show a left click in the format of `computer_toolset_20260801`:

```json
{
  "name": "left_click",
  "toolset_name": "computer",
  "input": { "coordinate": [500, 300] }
}
```